For a decision that matters, a single forecast should be compared with at least one more, since the same input files produce different numbers from one run to the next. Gaps in the supplied literature show up at the end, where the closing message names papers that were wanted but not found. Both points are stated in the README for Clinical Trial Forecast, the Claude Science skill in Anthropic's `anthropics/life-sciences` repository.